One number survived the migration of a world-history quiz bot: `max_tokens` of `1`. It made sense on Claude Opus 4.5, where a prefill (a final `assistant` message reading `The answer is (`) led straight into a single letter. The bot now targets Claude Haiku 5.5 (`claude-haiku-5-5`), which doesn't accept a prefill, and asks for the letter in the system prompt.

On a model without prefill support, `max_tokens` has to be high enough for the whole response. The visible letter may be only part of it: on models where thinking is always on or on by default, thinking tokens also count toward `max_tokens`. Claude Haiku 5.5 uses adaptive thinking, in which Claude determines when and how much to think, whenever the `thinking` parameter is omitted. On Claude Opus 5.6 and Claude Sonnet 5.6, thinking is always on.

The developer raises the limit to cover thinking plus the answer.